Picture a backend endpoint whose callers always expect the same JSON layout, and whose response body is to be written by Claude. The developer needs a way to fix that layout in advance. On Claude Platform this is done by writing the layout as a JSON schema and sending it together with the prompt, so that a supported model like `claude-sonnet-5-6` answers in that shape. The feature behind this is called structured outputs, it has stable status, and it is the one to pick when Claude's answer must be formatted as an API response.